After three hours, a network technician at a publishing house finally fixes a stubborn printer problem. He knows that in a month he will have forgotten the steps, and that a coworker will hit the same fault and start from nothing.

The LogMeIn Resolve connector for Claude offers a way to capture the fix. According to its marketplace listing, it can turn a resolved issue into a Knowledge Base article while the detail is still fresh. The connector's Knowledge Base tools, marked `kb` in their names, include:

- `create_kb_document`
- `create_kb_draft`
- `create_kb_folder`
- `delete_kb_document`
- `delete_kb_draft`
- `delete_kb_folder`

The technician can ask Claude to write up the resolved printer issue as an article right after closing it. The listing says creates and updates are for the user to approve, and the connector requires a LogMeIn Resolve account.